`phone:write:user_customized_number`, `phone:delete:user_customized_number` and `phone:read:list_user_customized_number` are the granular OAuth scopes for a Zoom Phone user's customized outbound caller ID numbers. They correspond to adding, removing and listing those numbers. The Zoom plugin's `granular-scopes.md`, in Anthropic's knowledge-work-plugins repository, shows each one unsuffixed and also with `:admin` or `:master`, for example `phone:read:list_user_customized_number:master`.